**`POST /api/v2/spans/events/search` (Datadog APM)**

`POST /api/v2/spans/events/search` searches spans in Datadog APM (application performance monitoring). Its body is wrapped in a JSON:API envelope, meaning a `data` object with `type` and `attributes`:

```
{"data":{"type":"search_request","attributes":{"filter":{"query","from","to"},"sort","page":{"limit","cursor"}}}}
```

The datadog-api skill in Anthropic's claude-tag-plugins repository adds that `POST /api/v2/spans/analytics/aggregate` aggregates spans with the same envelope, and that its `attributes.compute` and `attributes.group_by` work like log aggregation.